Lucía administers a media company's cloud setup, where developers call Claude through Vertex. One team wants more freedom in how its app authenticates. Another wants to send traffic to an address that isn't tied to one region, and a third prefers one that spans several US regions.

Each request matches a Vertex addition in the Anthropic TypeScript SDK (anthropic-sdk-typescript). Version 0.56.0 (2025-07-03) added AuthClient interface support for more flexible authentication. Version 0.58.0 (2025-08-05) added support for the global endpoint. Version 0.83.0 (2026-04-03) added support for the US multi-region endpoint.

Lucía points the first team to the AuthClient interface, the second to the global endpoint and the third to the US multi-region endpoint. That last one is the newest of the three, so code from before the 0.83.0 release lacks it.